For zero data retention (ZDR), Agent Skills used through the Claude API have the status "not eligible." Agent Skills are organized folders of instructions, scripts, and resources that extend Claude, used in Messages API requests through the `container` parameter. Because the feature falls outside ZDR, Skill data is retained according to the standard policy.